A meal-delivery support agent has a cleanup job that shortens long order lookups in old messages. The developer reasons that messages already queued for summarizing will never be sent again, so trimming them is harmless.

It is not, if the session continues in the meantime. With on-demand compaction on the Claude API (beta `compact-2026-09-04`), turns keep running against the full history until the `compaction` block arrives. After the block is adopted, nothing that came before it is sent. The kept turns are nevertheless checked against the summarized messages as they stood when the compaction request went out.

So the cleanup job must leave those messages untouched between the compaction request and adoption. During that window the application only appends new turns, then drops exactly the messages the compaction request carried.